**Getting a user's value into the instruction text**

Kwame, a graduate student, is writing a Python Model Context Protocol (MCP) server with FastMCP for his lab's reports. His function receives a document id, but he has left the body empty because he is unsure how to place that id in the wording and what to hand back.

The function is an MCP prompt, which returns a list of messages that a client can send straight to Claude. Kwame can build the text with a Python f-string that interpolates the parameter, then wrap it in `base.UserMessage` and return it inside a list:

```python
from mcp.server.fastmcp.prompts import base

def format_document(
    doc_id: str = Field(description="Id of the document to format"),
) -> list[base.Message]:
    prompt = f"""
Your goal is to reformat a document to be written with markdown syntax.

The id of the document you need to reformat is:

{doc_id}
"""

    return [
        base.UserMessage(prompt)
    ]
```

The `{doc_id}` placeholder is replaced with the supplied id.